**Is there any way to use VistaPrint from inside Claude? I order flyers and shirts for my shop and wondered if the two connect.**

Yes. VistaPrint has a plugin listed in the Claude marketplace, at claude.com/marketplace/plugins/vistaprint. The listing carries the tagline "Create custom printed products," which sums up what the plugin is for. To get it, you use the "Add to Claude" button on that marketplace page, which opens in a new tab. The listing describes VistaPrint as a company that helps small businesses turn ideas into custom printed products, and it names the tools that come with the plugin, among them search_products, get_price and add_to_cart.